Having registered an S3 bucket in Java without mentioning any beta flag, a developer at an escape room booking company concludes that the library handles flags everywhere. She starts writing the next step, linking the bucket to a workspace, with none.

The two calls differ. For customer-owned storage in Enterprise Frontier Safeguards (EFS, in beta), the Anthropic SDK adds `anthropic-beta: efs-2026-10-01` by itself only on External Storage requests, the ones that deal with Anthropic's record of the bucket. Attaching or detaching storage is a workspace request that sets `inference_data_privacy`, and there the SDK leaves the header off.

She has to pass `efs-2026-10-01` to the SDK herself on each such workspace request. The rule is the same in Python, TypeScript, C#, Go, PHP, Ruby and Rust. With the `ant` CLI, the value goes in the `--beta` option.